**Q: An API key and an old install of the Anthropic SDK should be enough to try async tools in Managed Agents, right?**

Not quite. Async tools, which let your client run a slow custom tool in the background while it keeps messaging the agent, are part of Claude Managed Agents, a beta with the header `managed-agents-2026-04-01`. Building a client for them takes three things:

1. The latest version of the SDK, so upgrade that old install first.
2. A credential that the SDK can find. A CLI sign-in is one example.
3. An agent environment.

Your list has the SDK version wrong and leaves out the environment. Once all three are in place, you create an agent with a custom tool, create a session for it with async tools turned on, and write the program that reads the session's events.